**Surely the Compliance API's Security posture endpoint and the Security posture page share one stored result, so a mismatch means my counting code has a bug?**

Not necessarily, because they don't share a result. Every API request evaluates all controls again, and every page load does too. A setting can change between the two, or fail to be read for only one of them.

Two structural differences matter as well. The response leaves out some controls that the page counts, which can lower both your passed figure and your total. And an automatic control whose check fails while a Completed attestation is in effect appears as Passed on the page, while the response rates it `failed`. That case raises your `failed` count above the page's and lowers your `passed` count.